Subfolders of `agents/` in a Claude Code plugin are loaded recursively, so an agent's Markdown file doesn't have to sit at the top of that folder. Each file defines a subagent, a separate assistant that Claude can delegate a task to. By default, Claude Code builds the agent's scoped name from the plugin name, every subfolder name, and the file name, joined with colons. This layout loads as `my-plugin:review:security`:

```text
my-plugin/
└── agents/
    └── review/
        └── security.md
```

A frontmatter `name`, or listing the file in the `agents` manifest field, changes that name.